`"summarized"`, `"omitted"`, `"updates"` and `"titles"` are thinking `display` values in the Claude API, and each puts different content into streamed `thinking_delta` events. `"summarized"` sends the summary text, which some models release only after the reasoning ends. `"omitted"` sends an empty string in at least one event. `"updates"` sends text in progress update blocks and an empty string in reasoning blocks. `"titles"` sends one thinking title in each event that has text.